**Decision guide: what to ask the ALL Accor plugin for Claude**

The Claude marketplace listing for ALL Accor, a plugin for searching and booking Accor hotels, says that users can discover, compare and book rooms in 110+ countries, choosing from 5,700+ Accor hotels and residences that span smart economy to exceptional luxury. How to begin depends on what the traveler already knows.

**The hotel is known.** Name it. The plugin then lets the traveler see which of its rooms are available for the chosen dates.

**Only the mood, place or budget is known.** Ask in everyday words. The listing's own examples are "budget stay tonight under €150" and "romantic spa hotel in Paris".

**The type of stay is known.** The listing matches Accor brands to four types of stay:

| Type of stay | Brands that the listing names |
|---|---|
| Luxury escape | Sofitel, Fairmont, Raffles, Orient Express, Banyan Tree |
| Lifestyle experience | Mama Shelter, JO&JOE, Tribe, 25hours |
| Comfortable stay | Novotel, Mercure |
| Practical city break | ibis, ibis Styles |

By this grouping, someone planning a practical city break would look to ibis or ibis Styles, while someone after a luxury escape would look to a brand such as Raffles or Sofitel.

The listing also says that users can compare options and explore the surroundings, and that they book on ALL.com.